# Why usage keeps growing when a session looks quiet

A finance-minded developer watching a Claude Managed Agents session with async tools (beta, header `managed-agents-2026-04-01`) may see usage rise while little appears on the stream. Several mechanisms explain this.

**A running MCP Task.** An MCP server can handle a slow call as an MCP Task. The task has the same events as any other MCP tool call, and its `agent.mcp_tool_result` event arrives only when the call ends. The agent can't see intermediate progress, even if the MCP server reports it. Throughout the wait, the thread stays `running`, so runtime accrues.

**A reminder to a silent subagent.** After reading a script's output, a subagent can wait without answering the primary thread. The server can prompt it to reply one time, and that reminder adds a model request. The subagent's final reply still waits for its turn to end, though it can send a message sooner.

**An advisor consultation.** A thread remains `running` while it consults an advisor model, and an incoming message can wait for the advice. The advisor's own thread doesn't use async tools, and neither does the thread of an outcome evaluation.

**Work already open at the budget cap.** A session budget doesn't stop list cost at the exact cap. Open scripts and their open calls can carry on and add to the list cost until they end. If you allow a waiting call at the cap, it runs.

One group of scripts is at risk at the cap: those the server paused because the agent has a lot of unread output. The server ends them once none of their thread's calls runs or waits on you. If their work is worth the extra spend, raise or remove the budget before any open call on that thread gets a result, and before answering a call that waits on you.